**An API key appeared in turn 3 and has since been folded into a compaction summary. How far does the cleanup have to go?**

As far as the text spread, because safety and privacy come before keeping thinking valid. On Claude models with preserved thinking, such as Claude Fable 5.2, handle a secret or personal data that must be deleted like this:

1. Remove the text from the original message and from every message and summary that repeats it.
2. If a compaction block (the summary the Claude API wrote) holds it, delete that block and start from a summary of your own.
3. Delete every `thinking` and `redacted_thinking` block after the first place it appeared. If that place was `system` or `tools`, delete all of them.

Sending `"drop_block"` doesn't replace step 3.